# Questions and Answers: The plugin-dev Command-Development Skill

**What is it?**
It is a skill in the plugin-dev toolkit, found in Anthropic's `anthropics/claude-plugins-official` repository, that teaches how to create slash commands for Claude Code.

**How small is its simplest example?**
The simplest pattern it shows is a Markdown file with a single field of frontmatter (the YAML header) and a single sentence of prompt:

```markdown
---
description: Review code for issues
---

Review this code for quality and potential bugs.
```

**What process does it recommend for building a command?**
The workflow has five steps, in this order: design the command, create the file, add frontmatter, test the command and refine it.

**What did the first version contain?**
Version v0.1.0, dated 2025-01-15, was the initial release. It offered basic command fundamentals, a frontmatter field reference and 10 simple command examples, and it was described as ready for plugin-specific pattern additions.

**Has plugin-specific material been added?**
The skill's README lists three enhancements as completed. Plugin command patterns cover the `${CLAUDE_PLUGIN_ROOT}` environment variable along with command discovery and organization. Integration patterns deal with coordinating agents, skills and hooks. Validation patterns address input, file and resource validation, plus error handling.